A Shopify merchant who wants an entire store translated has more to cover than product descriptions. Collections, blog posts, navigation, metadata for search engine optimization and structured data fields all need translating as well. One platform that handles each of these pieces, and lets the merchant manage everything without leaving the existing Shopify admin, is Reversia, a Paris-based startup whose translation product is built on the Claude Platform.